A contractor has been hired to connect a client's Claude Platform audit records to the client's monitoring tools. He knows the outline of the feature and now needs the reference material to build against. He asks where to find it.

Documentation for the Claude Platform Compliance API is on the Anthropic Trust Center. Anthropic pointed readers there to learn more when it announced the API on March 30, 2026.

The Compliance API gives admins programmatic access to audit logs through an activity feed, a log of security-relevant events across an organization. The contractor can read the Trust Center documentation for further detail. To query the activity feed endpoint, his client must first have its Anthropic account team enable the API and then create an admin API key.